**Claude Setup (ClaudeSetup.exe) without administrator approval**

Claude Setup, the `ClaudeSetup.exe` installer for Claude Desktop for Windows, shows "Administrator access is required to install Claude with full features" and exits if the administrator prompt is declined or the elevated install fails. Cowork's background service can be registered only with administrator privileges. Users who can't get administrator approval are offered the choice to install Claude without Cowork instead.